**Advice column: "Can my Claude API key just never expire?"**

*I maintain an unattended job that our whole team depends on, and it calls Claude with a Developer API key. I'm tired of replacing the key. Should I make a personal key in the Claude Console, set it to Never, and move on?*

There are two decisions in your question, and the type of key matters first.

A personal key acts as you, with your roles. It stops working when you leave the organization or are removed from it, whatever expiration you picked. A shared or unattended workload that has to use a key should have a service account key instead. That key acts as a service account, keeps working when any one person departs, and stops when the service account is archived. Only organization admins can create service account keys, so you will need to ask one. Admins can make every other type as well: organization-scoped personal keys (as organization developers can), plus workspace-scoped personal keys and legacy workspace keys, because admins hold the Workspace Admin role in every workspace.

Now the expiration. **Never** is meant for a key that you store in a secrets manager and rotate yourself. It removes the deadline, and the rotation remains your job. It may also be missing from the dialog. When an organization has a maximum expiration policy, the Console withholds **Never** and caps presets and custom dates at that maximum.

If your key ends up with a date, plan around it. The Console's API keys table lists each key's expiration, and the Admin API returns `expires_at` for each key through List API Keys and Retrieve API Key. Reading that value lets you swap in a new key before the old one lapses.